**Q: I'm writing error handling for the Claude Files API. Which file-specific failures are documented, and what HTTP statuses come with them?**

The Files API reference lists three error codes. Two arrive with HTTP status 400: `file_not_downloadable`, for a file that has `downloadable: false`, and `storage_quota_exceeded`, for an organization whose file storage quota is exhausted. The third, `file_expired`, arrives with HTTP status 404 and means the file's `expires_at` has passed.

Because `file_not_downloadable` and `storage_quota_exceeded` share status 400, the status alone does not tell them apart. The `error_code` value identifies which of the two conditions occurred.